**Q: How far can I tailor Anthropic's Small Business plugin? One of my systems has no official connector.**

A: That case is covered: saying "Connect to my ERP" connects a tool that has no official connector. Two other phrases customize the plugin as well. "Update my brand" puts your colors and logo on every page, working from one link. "Automate this" turns a task that you repeat into a named skill. The README lists these three phrases under "Make it yours." The plugin's Setup & building group has five skills: smb-onboard, smb-router, brand-style, build-agent and build-connector.